`call.id` and `call.toolset_name` supply the two variable values in the dict that answers a skipped browser call in the Anthropic Python SDK. `call` is a `tool_use` block from Claude that your manual loop doesn't run, because an earlier call in the same turn failed. The id goes in `tool_use_id`, and the toolset name is copied under its own key. The type, the content text and the error flag never change. The browser toolset is in beta.

```python
{
    "type": "tool_result",
    "tool_use_id": call.id,
    "toolset_name": call.toolset_name,
    "content": "Not executed: an earlier action in this turn failed.",
    "is_error": True,
}
```